**I'm new to Italian site paperwork. If a price has to be set after work has already started, what does the Plintify plugin for Claude offer?**

The skill for that is `nuovi-prezzi`, which covers new prices in corso d'opera, meaning while the works are in progress. Plintify's marketplace listing describes two outputs. The first is the analysis of each new price, built from the prezzi elementari (elementary prices) with their source, plus spese generali (overheads), utile (profit) and any ribasso (discount), where one applies. The second is the draft of the verbale di concordamento, the agreement report.